**Handing a subtask to a fresh context**

When a piece of work such as a review or a research pass can stand alone and should run in a fresh context, the Claude Agent SDK feature to reach for is subagents. You configure them by passing the `agents` parameter along with `allowedTools: ["Agent"]` (TypeScript spelling). Agent teams are a separate feature: they coordinate multiple Claude Code instances from the CLI and are not directly configured through SDK options.